**The usage-credits row on Team and Enterprise**

The usage-credits row in Claude Code's `/usage` shows Team and Enterprise members their own spend for the current month. That spend is measured against any limit the organization set that applies to the member. When a member has no limit of their own, the spend appears with no limit beside it. A limit covering the whole organization is not displayed in the row, and while usage credits are off for the member, `/usage` has no such row.